Marcus is a student who built a flashcard plugin over a weekend. He uses Claude on a Free account and wants his plugin in the catalog that people browse inside Claude, so he checks what he needs before filling anything in.

That catalog is Anthropic's directory, and the first requirement is the plan. Submissions come from a claude.ai account on one of five plans: Pro, Max, Ultra, Team, or Enterprise. A Free account can't submit, so Marcus can't list his plugin from the account he has now. With a Pro, Max, or Ultra plan he would submit from his own account, with no role to check. Team and Enterprise also qualify, but there the submitter needs the right role, such as Owner. Once on a paid plan, he starts in the developer portal at claude.ai/directory/manage.